# Canvas API and Raw Data Pipe compared

The Zoom Video SDK for Windows can deliver a participant's video in two ways. The API reference in the partner-built Zoom plugin (anthropics/knowledge-work-plugins) labels the Canvas API as recommended and the Raw Data Pipe as advanced.

| | Canvas API | Raw Data Pipe |
|---|---|---|
| Interface | `IZoomVideoSDKCanvas::subscribeWithView(HWND)` | `IZoomVideoSDKRawDataPipe::subscribe(delegate)` |
| Intended use | Standard apps, best quality | Custom processing, effects, recording |
| Who renders | The SDK, directly to the app's window | The app |
| YUV conversion | Not needed | The app converts YUV to RGB |

On the Canvas path, the app passes its window handle (`hwnd`), an aspect mode and a resolution:

```cpp
IZoomVideoSDKCanvas* canvas = user->GetVideoCanvas();
canvas->subscribeWithView(hwnd, ZoomVideoSDKVideoAspect_PanAndScan, ZoomVideoSDKResolution_Auto);
```

On the pipe path, YUV420 frames arrive at a delegate, an object the app implements to receive callbacks. The app converts each frame and draws it with GDI, DirectX or OpenGL:

```cpp
class MyRenderer : public IZoomVideoSDKRawDataPipeDelegate {
    void onRawDataFrameReceived(YUVRawDataI420* data) override {
        // Convert YUV to RGB, then render with GDI/DirectX/OpenGL
    }
};

IZoomVideoSDKRawDataPipe* pipe = user->GetVideoPipe();
pipe->subscribe(ZoomVideoSDKResolution_720P, myRenderer);
```

Three of the SDK's six raw data interfaces appear in that second snippet. `IZoomVideoSDKRawDataPipe` is the video/share raw data pipe, `IZoomVideoSDKRawDataPipeDelegate` is the video/share raw data sink, and `YUVRawDataI420` handles YUV data in I420 format. The remaining three are `YUVProcessDataI420` for YUV processing data, `IYUVRawDataI420Converter`, which is an I420 YUV converter, and `AudioRawData`, which handles 16-bit PCM audio.